A director at an insurance company has lost her phone, and the security engineer wants her logged out of Claude. His request is refused because she is one of the organization's owners. He had called Sign Out User in the Claude platform's beta organization Users API:

```
POST /v1/organizations/users/{user_id}/sign_out
```

The error was `cannot_sign_out_owner` with HTTP status 403. It means the member is an owner or has owner permissions, and this API key or token cannot sign them out. There is a way through under one condition: in a Claude Enterprise organization, an API key with the `write:members` scope can sign such a member out. If the company is a Claude Enterprise organization, the engineer can retry with such a key. The primary owner is a separate case, whom no API key or token can sign out.